**Q: I installed the commerce-builder plugin for Claude Code and see a skill called commerce-trust-safety. What's in it, and when does it kick in?**

That skill, from Anthropic's GitHub repository anthropics/commerce-agents, lists the rules that the reference shopping and merchant agents enforce in code for third-party content, writes, identity and memory. Each rule comes with the module that implements it, and two more rules cover adversarial evals. It is meant to load when you are handling untrusted tool results, guarding a write tool or scoping what an agent remembers. The same rules appear in `docs/safety.md`. Merchant staging, guardrails, approval and marketplace posture are handled in a separate skill, commerce-merchant-operations.